**I closed my laptop lid while Claude Code was starting up, and now one MCP server shows a timeout mentioning sleep. Do I need to redo its configuration?**

Reconnect before changing anything. For the message `MCP server "<name>" connection timed out. Your computer went to sleep or its clock changed while connecting.`, connect to the server again and keep the computer awake until the attempt completes.

In an interactive Claude Code session:

1. Run `/mcp`.
2. Select the server.
3. Select **Reconnect**.

A successful connection means there is nothing to fix. If the identical message returns even though the computer stayed awake and nothing changed its clock, report the error.